**Keeping a person in charge of server-initiated model calls**

An MCP server can ask a client to run a language model on its behalf without holding any API keys of its own, and for trust, safety and security a human SHOULD always be able to deny such a request. The Model Context Protocol leaves the interface pattern open but recommends, at SHOULD level, that clients provide user approval controls for Sampling requests. This recommendation belongs to version `2026-07-28` of the specification, where Sampling is deprecated and new implementations SHOULD NOT adopt it.